Rows of numbers do not say which round is ahead or what the loop plans next, so the `/claude-api hillclimb` workflow for Claude-powered apps adds one sentence for each under its status table. In an example run, round 1 leads with a test score of 0.70, and the plan is to combine the round-1 rule, a when-to-search rule, with `effort=medium` and then re-check latency. These two statements form the closing line that opens with "Best so far:" and continues with "Next:".